Science and Engineering Practice, Disciplinary Core Idea and Crosscutting Concept each get a bullet of their own when Claude states the goals of a science lesson, and each name is written out in full as the bullet's label. The dimensions are not to be merged into a single vague objective. This one-bullet-per-dimension format is how the `k12-lesson-plan-creation` skill, in Anthropic's GitHub repository anthropics/k12-teacher-skills, presents three-dimensional learning targets.